Another install name and a new directory are both required for the second install in a certificate option change on a Claude Enterprise MCP tunnel. Use the chosen name in every step and every command that concerns the second install. Do the work in the new directory, which keeps the files of the first install from being overwritten.